The result of an eval hill-climbing run (`/claude-api hillclimb`), in which a Claude-powered app is edited and rescored over several rounds, is a test-set delta: the difference between the final test-set score and the score at the starting point. Gains on the cases that were read during iteration are a different thing. Those gains are part of the process of finding changes, and they are not presented as the outcome.